When a new voicemail lands, a plumbing dispatcher's Cloud Functions handler should summarize the transcript with Claude. The author knows the function has a Google identity attached but not which address to call to get signed proof of it.

The proof comes from the Google Cloud metadata server, which the code calls from inside the workload. It returns a signed identity token on demand:

```text
GET http://metadata.google.internal/computeMetadata/v1/instance/service-accounts/default/identity?audience=https://api.anthropic.com&format=full
Metadata-Flavor: Google
```

The second line is a request header that goes with the `GET`. The token describes the user-managed service account attached to the function. It is the input to Workload Identity Federation on Claude Platform: the handler exchanges it at `POST /v1/oauth/token` for a short-lived Claude API access token. Cloud Run, App Engine, Compute Engine, and GKE with Workload Identity use this same URL.